**Changing the managed settings mode and group order together**

An administrator of a Claude Enterprise organization who wants to switch Claude Code managed settings between `organization` and `rbac_groups` mode and also reorder the RBAC Groups by precedence can do so in a single request. Both changes land in one atomic write, and either one can also be sent alone. The Claude API call for this is `POST /v1/organizations/claude_code/managed_settings/configuration`, named Update Claude Code Managed Settings Configuration, part of the beta Claude Code Managed Settings API.